The **Refresh** button for a linked cloud account in Anthropic's Verification Portal doesn't always end with a Claude Platform organization linked. Two messages describe that outcome, and each has its own remedy. “No Claude Platform organization was found for this account” calls for another click on **Refresh** in a few minutes, provided that the organization was created recently. “The Claude Platform organization on this account is already managed under another Verification Portal profile” calls for signing in as an admin of that organization or contacting Anthropic support.